The Compliance API is offered on a self-service basis to Claude Enterprise organizations and to standalone Claude Console organizations that are eligible. Setting it up covers enabling the API and creating keys, and the role it requires depends on where the work happens. In the Claude Console, the person must be an organization admin. In claude.ai, the role is primary owner or organization owner. At admin.claude.com, it is parent organization owner.